The product lead at a property-management company, Kofi, reviews the new sign-up flow for the company's remote, Verified connector. Landlords who choose their Claude account jump directly to Claude's approval page, and Kofi would like them to see the company's own site before they approve anything.

Signing in with Claude, which is in beta for connectors, allows for this. When a person chooses to sign in with Claude, Claude sends the parameter `idp_hint=claude` to the connector's authorization server. Instead of redirecting immediately, the server can answer such requests with a page of its own. That page shows one Claude button and the product's name, and it appears before Claude's approval page. Kofi asks his engineers to build it with a button reading "Continue with Claude". The page is optional and doesn't replace the required Claude button on the login page.